# Questions admins ask about where a Claude Tag custom connector ends up

A custom connector links Claude Tag to an HTTP API that is absent from the **Add a connector** list.

**If I add one from the Claude's connectors tab, who gets it?**
Every workspace and channel does, as soon as you save, provided the host isn't on that tab yet.

**Is that also true for a second credential on the same host?**
No. When the host already appears under **Custom hosts**, the new credential begins switched off everywhere and stays so until you choose where it applies.

**Can I limit a connector to a handful of channels?**
Yes. Restrict it to those channels on the connector's page.

**How do I create one for a single workspace or channel?**
Start on that place's page. Under **Claude's access**, click **Add** and select **Connector**. On the **Connectors** tab, select **Custom connector** under **Connect new**, then click **Continue**.

**What if the places I want are already covered by a bundle?**
Add the connector to the bundle, and it applies where the bundle applies. Open the bundle's page, click **Add** under **What's in it**, choose **Connector**, and select **Custom connector**.

**Does anything I create here appear outside Claude Tag?**
It can with the **MCP Connector** credential type, which connects Claude to a connector from your organization's connector library. A new connector registered from the form through **Add custom connector…** joins that library on the **Connectors** page at `claude.ai/admin-settings/connectors`. If you later remove the Claude Tag connector, the library entry remains.